The Transports Working Group of the Model Context Protocol (MCP) counts public discoverability as one of its success criteria. Three kinds of information must remain publicly discoverable: decisions, the status of proposals, and the supporting rationale. They can be held in the working group repository, `modelcontextprotocol/transports-wg` on GitHub, or be linked from it.